**Q: Someone told me Claude's organization analytics tracks whether Claude Code's file modification proposals get accepted or rejected, tool by tool. True?**

True. The Claude platform's beta organization Analytics API defines two related objects for this. `BetaAnalyticsToolActions` holds per-tool accepted/rejected counts for Claude Code file modification tools. `BetaAnalyticsToolActionCounts` holds those counts for a single Claude Code tool type, in two numeric fields:

```
accepted_count: number
rejected_count: number
```

The `accepted_count` field is the number of tool proposals accepted, and `rejected_count` is the number of tool proposals rejected. The scope of `BetaAnalyticsToolActions` is specifically the Claude Code tools that modify files.